At an interior-design studio, a stylist deletes a claude.ai chat that had fabric swatch photos attached. The studio's mood-board indexer waits for the chat to vanish and for a deletion event per photo. Neither happens, but the photos no longer download.

The Claude Compliance API handles a user's deletion differently from what the indexer expects. The chat does not return 404: it stays listed and readable, with `deleted_at` populated and its message content removed. Attached files are usually deleted along with it, with some exceptions, and those files get no `claude_file_deleted` activity.

Two changes fix the indexer. It should treat a populated `deleted_at` as the sign that the user deleted the chat. When reconciling missing attachments, it should also look in the Activity Feed for the chat's `claude_chat_deleted` activity, a value accepted by the `activity_types[]` filter.